A university lecturer wants to give a public talk where the audience watches, submits written questions, and speaks only when called on. He would also like to rehearse with his co-presenters first. The campus developer embedding Zoom must decide between a meeting and a webinar.

The webinars reference in the Zoom plugin's meeting-sdk skill, from Anthropic's knowledge-work-plugins repository, points to a webinar. In its comparison, webinar attendees are view-only and send no video, and they raise a hand to be unmuted, while meeting participants have both video and audio. Q&A and a practice session exist for webinars and not for meetings. Registration is described as common for webinars and optional for meetings, so the developer should expect that a sign-up step may be part of the flow.